A veterinary clinic chain is returning a leased server that ran, under Docker Compose, the private link between Claude and its appointment tools. The developer wants every key off the disk before the machine ships.

That link is an MCP tunnel on Claude Platform, a research preview feature, and its teardown has three steps. First stop the stack, then archive the tunnel from the **MCP tunnels** list in the Claude Console, and finally delete the `data/` directory:

```bash
docker compose down
# archive the tunnel in the Claude Console, then:
sudo rm -rf data
```

`data/` is the target because the private keys and certificates are stored in it. The tunnel token's location depends on how the tunnel was set up. The programmatic flow writes it to `data/tunnel-token`, so the deletion removes it. The manual flow keeps it in the shell environment, which deleting `data/` doesn't touch.